A tax-minded advisor serving a married couple with several accounts wants one place that shows what a round of portfolio changes will cost them. In the Claude for Financial Advisors plugin from Anthropic, section 4 of the Rebalance Rationale Memo, Tax & Cost Considerations, collects these items:

```
- Tax-advantaged accounts rebalanced first: [yes | the household has none]
- Estimated realized gains/losses (ST / LT): [ ]
- Wash sale check performed across household accounts: [yes/no — notes]
- Transaction costs: [ ]
```

ST and LT stand for short-term and long-term. The first line allows two answers: yes, or the household has no tax-advantaged accounts. The wash sale line asks about a check across the household's accounts and leaves room for notes. The plugin offers educational and operational support for advisors and is not investment, legal, or tax advice.